`send()` on the SDK thread helper for Claude API message threads (beta) resumes a paused turn when called with no messages. Use it after a response stops with `stop_reason: "pause_turn"`. The helper issues the continue request with an empty `messages` list, and on a 404 error it replays the conversation. The method is named `Send()` in Go and C# and `send_message()` in Ruby. In Python, with `thread` created by `client.beta.messages.thread(...)`:

```python
thread.send()
```